`write:spend_limits` authorizes two kinds of action in the Spend Limits API: setting or clearing per-user spend limits, and approving or denying increase requests. `read:spend_limits` supplies the view, namely the spend limit that applies to each member and the increase requests that members have filed. An Enterprise Admin API key for Claude Enterprise needs both to read and change limits, as the write scope excludes read endpoints.